"What paperwork do we owe Anthropic?" asks a hotel group that contracts directly with a guest-messaging product. The same afternoon, a boutique hostel operator, also a direct client, fails to appear in the comparison against Anthropic's file of qualifying companies.

For Enterprise Frontier Safeguards (EFS) on Claude Platform, matching a direct-agreement customer against the eligibility list ends in one of two ways. The hotel group is on the list, which makes it eligible. The messaging company can mark its user profile, and the hotel group has nothing to complete with Anthropic.

The hostel operator isn't on the list. Here the messaging company raises the case with its Anthropic account team and serves the operator as a customer without EFS until Anthropic approves it.